# The Three Steps of Delegation in Creative Work

Claude Academy's AI Fluency for Creative Work course treats handing work to AI as a decision with three components, taken in a fixed order: Problem Awareness, Platform Awareness and Task Delegation. Together they make up what the course calls Delegation.

**Problem Awareness** comes first. Before reaching for any AI tool, a writer, designer or musician gets clear on the problem that they are actually solving. At this stage the question is about the work, and no tool has been chosen.

**Platform Awareness** comes second. The course gives a direct reason for placing it ahead of any assignment: you cannot decide what to hand to a tool you do not understand.

**Task Delegation** comes third and assigns the work. It takes place only once the other two steps are done, so the assignment rests on a known problem and an understood tool.

Consider an illustrator with a book cover due. She first states what problem the cover poses. She then asks whether she understands the AI tool in front of her well enough to judge what it should be given. Only after that does she assign the work. Had she opened the tool and started handing it tasks, she would have begun at the third step with the first two unanswered.

The course also observes that Delegation decisions tend to collect around five recognizable roles. The lesson that follows Delegation and Diligence supplies the vocabulary for those roles and asks learners where their own practice already sits.